Claude Opus 5.6 gives opposite results depending on which way a Claude API conversation switches. Leaving Claude Fable 5.2 or Claude Mythos 5.2 for Claude Opus 5.6 keeps their reasoning, which is stored in thinking blocks. Going the other way, from Claude Opus 5.6 to Claude Fable 5.2 or Claude Mythos 5.2, drops the reasoning. The request still succeeds when the API drops blocks that the model can't read.